At a drone manufacturer, engineers paste bug descriptions from Linear into a chat with a firmware-review agent. The Python developer who runs it wants the ongoing conversation connected to Linear directly.

Claude Managed Agents (beta, header `managed-agents-2026-04-01`) does this with one session update:

```python
client.beta.sessions.update(
    session.id,
    agent={
        "tools": [
            {"type": "agent_toolset_20260401"},
            {"type": "mcp_toolset", "mcp_server_name": "linear"},
        ],
        "mcp_servers": [
            {"type": "url", "name": "linear", "url": "https://mcp.linear.app/sse"}
        ],
    },
)
```

The `mcp_servers` entry declares the server by URL under the name `linear`, and the `mcp_toolset` entry refers to it through `mcp_server_name`. Both arrays replace the session's current ones, which is why `agent_toolset_20260401` is listed too, and any other entry to keep must be included. The session has to be `idle` with no open workflow run. The saved agent is not modified.